**System prompt is fixed, tools are fixed, no summarizing. What else could fail the prefix check?**

Look at two less obvious causes. On Claude models with preserved thinking, such as Claude Opus 5.5, the prefix check fails when content before a returned thinking block has changed, or when a block between others is missing or moved. The first suspect is code that skips thinking blocks whose text is empty. Those blocks look disposable, but each assistant turn has to go back exactly as the Claude API returned it, empty blocks included. The second is rebuilding a saved conversation, so examine the code that restores stored history. Having an agent check your code is one way to locate the cause.